Backups of Claude's saved logins exist so that Anthropic can recover the data after an outage. Saved logins are the website credentials Claude uses to sign in for you in its browser, in beta and rolling out gradually on Pro, Max, and Ultra plans in the US. Anthropic backs up the database that holds them, and the backups are encrypted. A password that was removed, replaced, or expired can remain in those backups for up to about three weeks.